SDK tool runners take over the `allow`, `ask` and `deny` handling for custom tool calls in Claude Managed Agents (beta), so an application need not write those `evaluated_permission` checks by hand. The handling is present in Python SDK 2.16.0, TypeScript SDK 1.16.0, Go SDK 2.17.0 and later versions. A tool runner does not approve calls for you: the application still sends the `user.tool_confirmation` event for a call evaluated as `ask`.